Kenji maintains a monorepo and has written rules for how many people must sign off on changes to each folder. He wants to try them without blocking anyone's merge, and his manager asks what exactly the trial will cost.

Claude Approvals, a public beta agent in Claude Ship for Team and Enterprise organizations, checks GitHub pull requests against a policy file such as `.claude/approvals.yml`. It bills for two things. The first is classifier runs, where a classifier is something a policy rule names, such as `claude/code_review`. The second is any Code Review that the policy asks for, which can happen even where Code Review itself is off. These charges are based on token usage and come from the organization's usage credits. Kenji should start in observe mode, where the check reports what his policy would decide, and tell his manager that observe mode is billed too.